With the URL of a remote MCP (Model Context Protocol) server in hand, a user of Claude Desktop or Claude in the browser can attach that internet-hosted server in a few clicks. The URL gets entered in a dialog and confirmed with "Add". To reach that dialog, open Settings, click "Connectors", click "Add" at the window's top-right, and choose the dropdown item "Add custom connector".